**From an empty page to a media stream: four steps**

A web app that needs a working media stream from a Zoom Video SDK session goes through four steps in a fixed sequence. It first creates a client, then initializes that client, then joins the session, and finally asks for the stream. The partner-built Zoom plugin in the GitHub repository anthropics/knowledge-work-plugins records this sequence among the key points of its video-sdk skill's session join pattern, under the label "Lifecycle order":

```
createClient() → init() → join() → getMediaStream()
```